**Q: Adding error handling to my call that lists a role's permissions. Which endpoint-specific failures should I expect, and where do I read them?**

Read `error.details.error_code` in the response body. The Claude API's List RBAC Role Permissions endpoint (`GET /v1/organizations/rbac_roles/{rbac_role_id}/permissions`, beta, Claude Enterprise organizations only) has three specific codes. Two arrive with HTTP status 400: `organization_type_not_supported` and `parent_organization_required`. The third, `rbac_role_not_found`, arrives with HTTP status 404. Because the first two share a status, the status alone can't tell them apart, so branch on the error code. The endpoint can also return the API's general HTTP errors, as any method can, so keep a fallback path for those.